**I assume importing from Claude for Government Web gives me a full mirror in Claude Desktop, including the team projects my colleagues shared with me. Right?**

No, the import covers your own content. It copies your conversations along with their attached files, plus the projects you created, including each project's instructions and the files you added to it.

Three kinds of content stay behind in Claude for Government Web:

- Projects that other people shared with you.
- Files that other people added to your projects.
- Files that you added to someone else's project.

If you created a project and a colleague uploaded a spreadsheet to it, the project arrives in Claude Desktop with your instructions and your files, but without that spreadsheet.